Connecting a Datadog API key lets Claude Tag reach the Datadog API, but knowing which endpoints answer which questions takes instructions. Reusable instructions of that kind, written for one tool or one process, are called skills. Claude Tag takes them as a packaged set, and admins should add that package in every place the matching connector applies so that credential and directions come together. The package is called a plugin.